The 1Password integration for Claude, in beta on Mac, includes an approval step for the user. When Claude reaches a login during a browser task, 1Password shows which item Claude requested. The user then has three choices, each made with biometrics: approve the item, swap it, or deny it.